**Glossary: role names you will meet on Claude Platform**

The first five entries are organization roles, and they apply to Claude Console organizations only.

**`user`**: The smallest organization role. It grants the Playground and nothing more. Playground access is also the base that every other Console organization role includes.

**`claude_code_user`**: Playground plus Claude Code.

**`developer`**: Playground plus the ability to manage API keys. This role is also the threshold for user profiles, the records that attribute requests to an end customer. On the Claude API, `/v1/user_profiles` takes a Developer API key or a token scoped `workspace:developer`, from a person or service account at the developer role or higher. An Admin API key does not work for those endpoints.

**`billing`**: Playground plus billing management.

**`admin`**: Everything that the four roles above can do (Playground, Claude Code, API keys and billing), plus user management. No other Console organization role can manage users.

**`managed`**: A role from the separate set used by Claude Enterprise (claude.ai) organizations. Of that set, the API can assign only `user` and `managed`, so names such as `developer` or `billing` can't be assigned through the API there.

**Workspace roles**: A third family, held within a workspace. It has four members: `workspace_user`, `workspace_developer`, `workspace_admin` and `workspace_billing`.

**A spelling trap**: `workspace_developer`, with an underscore, is a workspace role. `workspace:developer`, with a colon, is the token scope that the user profile endpoints accept. `developer` on its own is the Console organization role.